**`zendesk.tickets.addComment` in the Zoom plugin's co-browsing guide**

`zendesk.tickets.addComment(ticketId, {...})` is the call that the Zoom plugin's customer support co-browsing guide uses to demonstrate Zendesk integration. It attaches a note to a Zendesk ticket stating that a Zoom Cobrowse session, a shared browsing session between agent and customer, has completed. The note's body includes the session PIN and the duration, and the comment is created with `public: false`.

```javascript
// Add cobrowse note to Zendesk ticket
await zendesk.tickets.addComment(ticketId, {
  body: `Cobrowse session completed. PIN: ${pin}. Duration: ${duration}`,
  public: false
});
```